The advisor tool pattern on the Claude API (a beta feature in which a cheaper driver model consults a more capable advisor model) works best when a cheap signal gates the consult. In an insurance claims agent, that signal could be a payout threshold or a fraud score band. The reason is that asking the driver to spot hard cases by itself requires the very judgment that the driver lacks.